**Bug hunt: four mistakes in a Claude Fable 5.1 loop (Anthropic Python SDK)**

This loop is meant to repeat `BATCH_NUDGE`, a sentence asking the model to group independent tool calls, as a turn-scoped system message (a beta entry with `clear_at: "next_user_message"`). `run_tools` is the author's own helper, which returns a list of `tool_result` blocks.

```python
sent = False
while True:
    messages = [m for m in messages[:-1] if m["role"] != "system"] + messages[-1:]
    response = client.beta.messages.create(
        model="claude-fable-5-1", max_tokens=16000,
        tools=tools, messages=messages)
    kept = [b for b in response.content if b.type != "thinking"]
    messages.append({"role": "assistant", "content": kept})
    if response.stop_reason != "tool_use":
        break
    messages.append({"role": "user", "content": run_tools(response)})
    if not sent:
        messages.append({"role": "system", "content": BATCH_NUDGE,
                         "clear_at": "next_user_message"})
        sent = True
```

1. **Old system entries are filtered out.** Removing or rewording them edits earlier turns, which invalidates the thinking blocks that followed them.
2. **The beta is missing.** The call needs `betas=["mid-conversation-system-clear-at-2026-08-21"]`.
3. **Thinking blocks are stripped.** The assistant turn belongs in the history exactly as returned.
4. **The nudge is sent once.** The Claude API clears it when a later user message exists, so each round of results needs a fresh copy, and the model reads only the latest.

The exit test is correct as written, since any stop reason other than `"tool_use"` ends the loop. The repaired version follows:

```python
while True:
    response = client.beta.messages.create(
        model="claude-fable-5-1", max_tokens=16000,
        betas=["mid-conversation-system-clear-at-2026-08-21"],
        tools=tools, messages=messages)
    messages.append({"role": "assistant", "content": response.content})
    if response.stop_reason != "tool_use":
        break
    messages.append({"role": "user", "content": run_tools(response)})
    messages.append({"role": "system", "content": BATCH_NUDGE,
                     "clear_at": "next_user_message"})
```

For annotations, `BetaMessageParam`, `BetaToolParam` and `BetaToolResultBlockParam` can be imported from `anthropic.types.beta`.